**Q: I assume the tools in Claude for Government Desktop are only useful to programmers. Is that right?**

No. Claude for Government Desktop also includes Claude Cowork, which Anthropic describes in terms of document and office work. Claude Cowork works directly with files on the desktop, and agency staff can delegate memo creation, RFP (request for proposal) reviews, casework and decks to Claude. The programming side is handled by Claude Code, which Anthropic says lets public sector teams build and modernize software systems. Both tools became available in public beta in Claude for Government Desktop on July 7, 2026.